A marketing consultant for dental practices complains that when he asks an AI assistant how to improve a client's search ranking, the answers could apply to any business at all. He wants to know why that happens and whether anything addresses it.

The listing for OpenSEO, a search engine optimization plugin in the Claude marketplace on claude.com, offers an explanation in one sentence: "Without quality data, AI gives generic advice." That is the listing's own argument. The listing goes on to describe keyword research, competitor research, backlinks and site audits, and connections with integrations like Google Search Console and Google Analytics.

If he wants to test the claim against his own clients' sites, he can add OpenSEO to Claude from its marketplace listing.